**Writing the markdown fallback table for a claude-api skill eval. Which columns, and do errored reps count toward the average?**

They don't count. The average covers status-ok reps only, a rep being one repeated run of a case. The table is what the claude-api skill's workflow delivers when neither `node` nor `bun` is installed to build `report.html`, and you compute it from `results.jsonl`. It lists the case, its split, and each variant's mean of the primary metric:

| case | split | baseline | v2 |
|---|---|---|---|
| `<id>` | `<split>` | mean over status-ok reps | mean over status-ok reps |

These are the same numbers the report builders would write to `trajectory/scores.tsv`. Hand over the trace file paths along with the table.